**Q: A skill from a folder that I added to Claude Code now shows up with the folder name in front of it. My other skills don't. What's special about this one?**

Its name likely looks like an MCP prompt's name. MCP is the open standard that Claude Code uses to work with MCP servers. Claude Code 2.1.361 (January 6, 2027) changed skills and commands from added folders whose names look like an MCP prompt's so that they run in this form:

```
<folder>:<name>
```

The change had two conditions: the skill or command comes from an added folder, and the name resembles an MCP prompt's. Use the prefixed form to run it.